**Printing spans while working in PHP**

If the goal is to watch spans appear in the console as a PHP script calls the Claude API, three statements are enough. The first builds the provider, the second registers it along with a propagator, and the third creates the Anthropic PHP SDK client. Place them before the first call you want traced. The printing itself comes from the OpenTelemetry exporter that `ConsoleSpanExporterFactory` creates and `SimpleSpanProcessor` feeds.

```php
$tracerProvider = new TracerProvider(new SimpleSpanProcessor((new ConsoleSpanExporterFactory())->create()));
Sdk::builder()->setTracerProvider($tracerProvider)->setPropagator(TraceContextPropagator::getInstance())->buildAndRegisterGlobal();
$client = new Client();
```